"Tool use" is a 13-lesson module in the Claude Academy course "Claude with Amazon Bedrock". It teaches extending Claude with custom tools and functions. Learners build apps with function calling, multi-turn tool interactions, and batch tool calling, and they make use of built-in utilities. The course also teaches how to design custom tools using JSON Schema.